**Q: I've named my tool something obvious, so I was going to skip the description. Does the Claude Cookbook evaluation example say anything about that?**

A clear name did not make up for missing documentation there. The "Tool evaluation" notebook (September 10, 2025, model set to `claude-sonnet-4-6`) tested a tool named `calculator` whose `description` and `expression` parameter description were both empty strings. In the sample report, the agent's feedback called the name "calculator" clear and descriptive. It criticized the absent tool description, which would have conveyed capabilities and limitations, and said `expression` was not well documented. Its recommendations were to document the supported operations and functions and to include examples of valid expressions showing proper syntax for common calculations.